Setting up a nightly job for a game studio, a developer needs one credential that can read both today's security control results and the log of sign-off events. She wants to know what permissions to ask her administrator for.

The job is the daily Security posture check in the Compliance API, which compares stored attestation activities with current results. It runs with a Compliance Access Key that covers the organization being checked. The key needs these scopes:

- `read:compliance_org_data` for the Security posture endpoint
- `read:compliance_activities` for the Activity Feed

As an alternative, the single scope `read:org_audit` serves both. She can request either the pair or `read:org_audit`, and she should confirm that the key covers each organization the job will compare. The Compliance API also has to be enabled.